# Worked example: bringing up an MCP tunnel on Kubernetes

Priya wants an agent to call an internal MCP server. MCP tunnels on Claude Platform are a research preview, so her team requested access first. She then installs the Helm chart.

The install fails. On Helm, the tunnel's setup component, which authenticates to the Tunnels API through a federation rule, runs as a pre-install hook Job, and a failed Job is kept for inspection. She reads its output:

```bash
kubectl logs job/mcp-tunnel-setup -n mcp-tunnel
```

The token exchange was rejected. Her federation rule expects the audience `https://api.anthropic.com`, while the chart's default is the scheme-less `api.anthropic.com`. She sets `api.wif.audience` to `https://api.anthropic.com`. Since Helm does not manage hook resources, she clears the old Job before another attempt:

```bash
helm uninstall mcp-tunnel -n mcp-tunnel
kubectl -n mcp-tunnel delete job mcp-tunnel-setup
```

The next install succeeds, yet the tunnel is absent from the agent MCP server picker. That picker shows a tunnel only when two conditions hold: the tunnel lives in the session's workspace, and it has at least one active certificate. The matching fixes are to open the session in the workspace where the tunnel was created, or to register a CA certificate. Priya finds that her session is in a different workspace, opens one in the right workspace, and sees the tunnel.

Her first tool call fails, and the proxy, which forwards requests to the upstream MCP server, logs `IP validation failed: <ip> is not a private address`. Her server's hostname resolves outside the RFC1918 private ranges. She confirms that the address is legitimate and adds the narrowest covering CIDR to `upstream.allowed_ips`. That setting replaces the RFC1918 default, so she also lists the private ranges that her other upstream servers use.